To find out when Cowork was switched on or off for an organization, query the Claude Compliance API endpoint `GET /v1/compliance/activities` and look at the `type` of each record. Switching Cowork on appears as `org_cowork_enabled` (the `OrgCoworkEnabled` object), and switching it off appears as `org_cowork_disabled` (the `OrgCoworkDisabled` object). Code that parses these records should allow for `previous_value` and `current_value` being absent, null or a boolean, since both fields are optional and nullable.